**When an MCP server wants its API key in an unlisted header**

Some remote Model Context Protocol (MCP) servers take their API key in a header that isn't among the choices Claude shows under Send as during custom connector setup. Pro and Max users and Team or Enterprise owners can still name that header themselves. An unapproved name produces an error on clicking "Add," and Support is the place to ask for it to be approved. The option that accepts such a name is "Custom header."